**Triage notes: from sign-in to meeting in the Zoom Windows Meeting SDK**

These notes order error codes by subject, from credentials to the meeting itself. Meanings and remedies are those of the Zoom plugin's Windows troubleshooting guide for SDK v6.7.2.26830.

**Credentials and license.** An invalid SDK key or secret fails SDK authentication with 3023; check the credentials. With 3024 the account does not support using the SDK, so verify the license type. A wrong user password gives 1002. After 6 failed attempts web login locks with 1019, and reactivation goes through support.

**Login verification.** The upper login codes are 7 `LoginFail_SMSCodeError`, 8 `LoginFail_SMSCodeExpired`, 9 `LoginFail_PhoneNumberFormatInValid`, 10 `LoginFail_LoginTokenInvalid`, 11 `LoginFail_UserDisagreeLoginDisclaimer`, 12 `LoginFail_Mfa_Required` and 13 `LoginFail_Need_Bitrthday_ask`. Code 12 means multi-factor authentication is required. Code 13 means date-of-birth information is needed, and "Bitrthday" is the listed spelling. `LoginFail_OtherIssue` is 100.

**Client version and token.** A client below the minimum version returns 102011, and one above the maximum allowed returns 102012. Downloading the latest SDK is the listed solution in both cases. An expired conference token returns 102014 and has to be replaced with a new one.

**The meeting.** A conference that does not exist gives 102006, so verify the meeting number. One that already exists gives 102004/103001, so choose a different number. A recurring meeting with no occurrence is invalid and gives 4502; verify its recurrence. A locked conference (102015/103011) needs the host to unlock it, and a reached attendee limit (102010/103006) means contacting sales for more attendees.